**Q: What does the Sentry triage example in anthropics/claude-quickstarts actually do?**

The Sentry triage quickstart, in `managed-agents/sentry`, is a scheduled Claude Managed Agents deployment. A cron schedule (`0 9 * * 1-5`) starts a Managed Agents session. That session searches Sentry through Sentry's hosted MCP server to rank the last 24 hours of issues and, when available, asks Seer for root-cause analysis and remediation guidance. The Seer step is optional. The agent then writes a one-page report to `/mnt/session/outputs/TRIAGE_REPORT.md`. No host process has to stay running, because the cron schedule and the Sentry OAuth credential both live on Anthropic's platform.